**Deployment pause alongside an interrupt**

Pausing a deployment belongs in the stop procedure for any scheduled agent in Claude Managed Agents (beta). The `user.interrupt` event stops the current model response, and the pause prevents a new scheduled run from starting. Manual runs are still allowed on a paused deployment. Archiving the deployment goes further and ends the schedule permanently. With either action, sessions already running continue, so the interrupt is still required.